**Am I right that a daily risk commentary agent, as Anthropic describes it, can take follow-up questions and leaves a record of why it said what it said?**

Yes on both counts. In Anthropic's guide "The AI investment firm", the daily risk commentary agent is the one that reads positions and market data each morning and drafts the sign-off commentary. When risk managers come back with follow-up questions, it answers them with the context of prior days. It also logs the reasoning behind everything it produces. The log therefore covers its explanations of what changed, its flags on positions close to a limit, and its drafted commentary.